An on-call engineer named Devendra wants his team's chat channel to hear about it whenever a script stops Claude Code from using a tool. The advanced reference of the hook-development skill, part of the plugin-dev plugin in anthropics/claude-plugins-official, has a Slack notification hook for this purpose:

```bash
#!/bin/bash
input=$(cat)
tool_name=$(echo "$input" | jq -r '.tool_name')
decision="blocked"

# Send notification to Slack
curl -X POST "$SLACK_WEBHOOK" \
  -H 'Content-Type: application/json' \
  -d "{\"text\": \"Hook ${decision} ${tool_name} operation\"}" \
  2>/dev/null

echo '{"decision": "deny"}' >&2
exit 2
```

The hook, a script run on a Claude Code event, reads its input with `input=$(cat)` and pulls out `.tool_name` using `jq -r`. It then posts a JSON `text` message to the address in `$SLACK_WEBHOOK`, saying that the hook blocked that tool's operation. After notifying Slack, it writes `{"decision": "deny"}` to stderr and exits with code 2, so one script both announces and performs the block.